A developer on a fitness app tells Claude, "I want members to join the live class without leaving our screen." One tempting shortcut is to fetch a meeting link from Zoom's REST API and open it in a browser, but that isn't what she asked for.

The Zoom plugin in Anthropic's anthropics/knowledge-work-plugins repository addresses this in its `build-zoom-meeting-sdk-app` skill, under a heading called "Hard Routing Guardrail (Read First)". It tells Claude to route any request to embed or join meetings inside an app's UI to a Meeting SDK implementation. It also says not to switch to a REST-only meeting link flow unless the user explicitly asks for meeting resource management or browser `join_url` links. Her request therefore goes to the Zoom Meeting SDK; only an explicit request for one of those two things would permit the switch.